Availability of server-side fallback is limited to select models, one API and two platforms. The feature retries a refused request on another model inside the same call, and it is in beta. It works through the Messages API, on the Claude API and on Claude Models on Google Cloud (Anthropic managed). Managed Agents doesn't offer it.